Jun logs in through the browser, approves access, and sees the login succeed. Back in the terminal, his test of the invoice server prints only `auth_required`.

When the MCP Inspector prints `auth_required` after a successful login, the MCP server refused the new token. The command shows the same message for a `401` and a `403`, so Jun has to send the token himself to learn which status it was:

```bash
curl -i -X POST http://localhost:3000/mcp -H "Content-Type: application/json" -H "Authorization: Bearer <token>"
```

He replaces `<token>` with the access token. If every token gets a `401`, the next places to look are the token's `iss` and `aud` claims and the servers' clocks. If every token gets a `403`, the cause may be a missing scope or a refused `Host` or `Origin` header.